`ask-caisey.md` in the Claude for Financial Advisors plugin tells Claude how to name an account when asking CAISey, the assistant of CAIS, about it. The word "account" goes after the account's name, as in "the Vasquez Family Revocable Trust account". The file explains that without that word CAISey searches its households for the name and finds none.